`storage_profile_mismatch` is an error code that the Claude API's Update Workspace endpoint (`POST /v1/organizations/workspaces/{workspace_id}`) returns with HTTP status 400, as the value of `error.details.error_code`. It says that the Workspace's storage and its user profile don't match. The rule behind it allows two arrangements: the Workspace and its storage have the same user profile, or both have none.